**Why is `actor` null on some rows of the Claude cost report?**

*A teammate sees user names in the organization cost breakdown, while I get nulls, sometimes on several separate rows. What makes that field empty?*

In the Claude API's beta `GET /v1/organizations/analytics/cost` endpoint, `group.actor` (the identity that usage is attributed to) reads null in four cases:

- `actor` isn't in `group_by[]`, since the field is populated only when you group by it.
- The usage has no attributable identity.
- The usage belongs to a user or federated identity, and the reader is a member who can see only some workspaces.
- The server cannot render the identity.

The third case may explain the difference from your teammate. The fourth can explain multiple null rows, because each distinct unrenderable identity keeps its own row.